Both `ToolSearchToolBm25_20251119Param` and its regex counterpart, `ToolSearchToolRegex20251119Param`, break a rule that holds for the other Anthropic-defined tools in the Anthropic Go SDK. Those other structs have `constant.*` types for `Name` and `Type`, so an empty `{}` marshals correctly. On the two tool-search params, `Type` is a string enum, and the developer is responsible for giving it a value.

```go
regex := anthropic.ToolSearchToolRegex20251119Param{
    Type: anthropic.ToolSearchToolRegex20251119TypeToolSearchToolRegex20251119,
}
bm25 := anthropic.ToolSearchToolBm25_20251119Param{
    Type: anthropic.ToolSearchToolBm25_20251119TypeToolSearchToolBm25_20251119,
}
```